**Q: We have a latency target per agent step. Is politely asking the advisor for short answers enough?**

Not if you need a guarantee. The Claude Messages API advisor tool (beta) offers two ways to shorten the advisor model's output. A brevity request in the user message is soft, and the advisor can exceed it. Setting `max_tokens` on the tool definition is a hard ceiling, so it suits a guaranteed bound on cost or latency. In Python:

```python
tools = [
    {
        "type": "advisor_20260301",
        "name": "advisor",
        "model": "claude-opus-5-6",
        "max_tokens": 2048,
    }
]
```

Choose the prompt-based request when you want to bias the advisor toward brevity without risking a cut in mid-thought. The two approaches can also be used together.